Say you had to change a customer's profile ten days ago and now want to do it again. A second change would put two within the same 30 days, which the Enterprise Frontier Safeguards (EFS) requirements rule out, as they allow at most one in any 30-day period. The expected state is no change at all. The thing being held steady is the end customer's user profile.